**Q: Multi-region endpoint on Google Cloud for Claude: what is it, and is it priced like global?**

It routes dynamically within a geographic area, and it costs 10 percent more than a global endpoint. On Claude Models on Google Cloud (Google managed), global and multi-region endpoints are offered starting with Claude Sonnet 4.5, Claude Haiku 4.5, and Claude Opus 4.5.

A third type, the regional endpoint, has a narrower model range: it is offered for Claude Sonnet 4.6 and earlier models. Regional endpoints carry the same 10 percent premium over global endpoints that multi-region endpoints do. For budgeting, treat global as the base price and add 10 percent for either of the other two, so $50 of global usage becomes $55 on a multi-region or regional endpoint.